Two MCP authentication situations got new handling in Claude Code 2.1.193. If servers need authentication when Claude Code starts, a startup notice directs the user to `/mcp`. If a tool call comes back with a 401 or 403 status, Claude Code runs the auth helper again and reconnects automatically. The helper that is re-run in that case is `headersHelper`.